Before approving a new tool for his department, a manufacturing plant's administrative manager asks a practical question: what exactly comes in the package? He is looking at the Operations plugin for Claude, and he wants a list of its parts.

The plugin's marketplace listing on claude.com shows these skills under "What's included":

- `capacity-plan` plans resource capacity.
- `change-request` creates a change management request.
- `compliance-tracking` tracks compliance requirements and audit readiness.
- `process-doc` documents a business process.
- `process-optimization` analyzes and improves business processes.
- `risk-assessment` identifies, assesses, and mitigates operational risks.

Two of the names begin the same way but do different jobs. He would turn to `process-doc` to write a process down and to `process-optimization` to improve one that is slow. All six skills come as part of the Operations plugin.